**Comment permissions on Claude Tag pages**

Claude Tag separates two abilities on a page it has published. Commenting is open to anyone who can open the page. Sending a comment to Claude, with **Send to Claude** or an `@claude` mention, is open to anyone who can post in the source Slack channel. A user who wants a page's comments to stop reaching Claude asks Claude, in the Slack thread, to stop watching that page.